**Is the Activity Feed one of the OAuth-only endpoints?**

*I've learned that Anthropic's service account and federation endpoints need an `org:admin` token, and I guessed the Compliance API's Activity Feed works the same way.*

It works the other way around. The Compliance API's Activity Feed takes an Admin API key, the kind that begins with `sk-ant-admin` and that organization admins create in the Claude Console. An `org:admin` OAuth token does not cover the feed, even though it covers nearly all Admin API endpoints of a Console organization, the OAuth-only ones included. A tool that reads the Activity Feed and also manages service accounts therefore needs both credentials. Keep them in separate shells or processes, because the SDK and the `ant` CLI choose the API key when both environment variables are set.